**Adding a system message from blocks in Java v3 (Claude API)**

To add a system message made of text blocks with Anthropic's Java SDK v3, which sends API version `2026-10-21`, pass the `TextBlockParam` values directly, without `ContentBlockParam.ofText`:

```java
builder.addSystemMessageOfBlocks(List.of(textBlock));
```

Beta code builds each block with `ofText`, `ofToolAddition`, or `ofToolRemoval` on `BetaSystemMessageParam.Content.SystemMessageContentBlock`. The block types differ from the general `ContentBlockParam` because system messages have a content class of their own. That class, which `addSystemMessage` accepts in v3, is `SystemMessageParam.Content`.